Jonas builds a code-search tool for an AI coding assistant. When it finds the program's entry point, he wants to point at the file and let the application decide whether to open it, instead of pasting the whole file into every answer.

A resource link fits. The Model Context Protocol (MCP) specification 2026-07-28 says a tool MAY return links to resources to provide additional context or data. The link gives a URI that the client can fetch or subscribe to:

```json
{
  "type": "resource_link",
  "uri": "file:///project/src/main.rs",
  "name": "main.rs",
  "description": "Primary application entry point",
  "mimeType": "text/x-rust"
}
```

One caveat matters for anyone writing the client side: resource links returned by tools are not guaranteed to appear in the results of a `resources/list` request. A client should not assume every linked URI will show up in that listing.